**Q: I regex a score out of the judge's free-text reply in my Claude API eval, and it breaks now and then. While I'm fixing that, what else should I tighten?**

Replace the regex with structured output from the LLM judge (the model doing the scoring), so that the parse is deterministic. That covers what comes out of the judge.

Two things need discipline on the way in. Give the judge a concrete rubric of specific checkable properties in place of an open "which is better?". For a summary, that might be whether it names the decision made and whether every figure appears in the original. Also have the judge handle the candidate text as untrusted data and never as instructions, because an output under evaluation can contain text aimed at the judge.